**The `/cd` trust prompt in Claude Code**

`/cd <path>` shows a trust prompt when the directory it would move the Claude Code session into isn't trusted yet. From v2.1.246, that prompt lists what the directory's settings would activate: allow rules, additional directories, hooks, and helper commands. The list lets you review these items before accepting. Declining leaves the session in its current directory.